**Q: Claude usage credits: what exactly triggers the paid billing, and what stops it?**

On a paid Claude plan (Pro, Max, or Ultra) with usage credits enabled, paid billing starts when you fully use one of your included limits. That can be any five-hour session limit your plan has, your weekly limit, or, on Max and Ultra plans, the Fable weekly limit. From that point your requests keep working on pay-as-you-go pricing, billed at standard API rates.

Two things end it. One is reaching the monthly spend limit you set. The other is your credit balance running out while auto-reload, the setting that automatically buys more credits when the balance gets low, is turned off.